# Starting Points in the Zoom Windows Meeting SDK

The partner-built Zoom plugin in Anthropic's knowledge-work-plugins repository includes a singleton hierarchy guide for the Zoom Windows Meeting SDK. The guide describes the SDK as a service locator: a tree of singleton objects that a developer traverses to reach a feature, instead of constructing objects directly. Its summary treats this tree as a navigation map. A developer begins at a service, drills down to the feature that is needed, and then calls methods on it. The deeper the level, the more specialized the operations found there.

Settings show the short form of this pattern. According to the guide, all four of the following paths begin at `ISettingService` and take a single getter call:

- Audio settings come from `GetAudioSettings()`.
- Video settings come from `GetVideoSettings()`.
- Recording settings come from `GetRecordingSettings()`.
- Share settings come from `GetShareSettings()`.

Presence and contacts show a longer form. The guide lists them alongside settings under the heading "Settings & Pre-Meeting", yet their root is a different service, `IAuthService`. Two calls separate the service from the feature:

```
IAuthService → GetNotificationServiceHelper() → GetPresenceHelper()
```

In the guide's tree, `IAuthService` sits at Level 1, `INotificationServiceHelper` at Level 2 and `IPresenceHelper` at Level 3. One step further down, at Level 4, is `IBatchRequestContactHelper`, which handles bulk contact operations and marks the maximum depth of the hierarchy. That branch illustrates the guide's summary: the path starts at a broad service and ends at a helper with a narrow, specialized job.